**Keeping each customer's access token fresh on a timer**

To keep a Linked billing customer's access token from expiring (Claude Platform OAuth, in beta), run the refresh function of Anthropic's Python sample at intervals shorter than 10 minutes for each customer. Most runs send nothing and hand back the stored token with its expiry. A network request happens only when 600 seconds or fewer remain. Renewing earlier takes a keyword argument, which cannot get past a hold, the flag meaning that the refresh token might have been used. The function is `refresh_connection()`:

```python
token, expires_at = refresh_connection(connection_id)
token, expires_at = refresh_connection(connection_id, force=True)
```